A research nurse in his first week at a study site opens a draft protocol and finds the pages on participant harm full of letter codes he cannot decode. The draft came from the clinical trial protocol skill in Anthropic's life-sciences repository on GitHub, whose Step 4 has Claude write an abbreviation list as Section 10.14.

The skill's example list spells out the safety terms. AE is Adverse Event and SAE is Serious Adverse Event. SUSAR stands for Suspected Unexpected Serious Adverse Reaction. CTCAE is Common Terminology Criteria for Adverse Events, MedDRA is Medical Dictionary for Regulatory Activities, and SOC is System Organ Class. DSMB means Data Safety Monitoring Board.

These entries are examples. The skill tells Claude to produce a complete list specific to each protocol, so the nurse should check Section 10.14 of his own draft for the terms it uses.